# How scheduled tasks change when Claude Desktop migrates to the Enterprise Admin Console

Automatic import is the Claude Desktop feature that copies a user's earlier work, on the same device, into an Enterprise Admin Console organization. Scheduled tasks are copied too, but three properties behave differently on arrival.

**Model.** Every migrated task arrives set to **Default model**.

**On or off.** A task keeps the state it had. The exception is a user who already created a scheduled task in the organization: that user's earlier tasks in the same tab, Claude or Code, can arrive turned off.

**Permission mode.** The result depends on the old mode and on what the task's tab offers when the device migrates. A task that ran on Auto or in bypass permissions mode arrives on **Auto** if its tab offers Auto. The two tabs use different tests:

* The Claude tab offers Auto only if `autoModeEnabled` is `true`.
* The Code tab offers Auto unless `autoModeEnabled` is `false` or a managed Claude Code setting turns Auto mode off.

All other tasks, and tasks whose tab doesn't offer Auto, arrive without their permission mode. A run that needs an approval then waits for the user until the user sets the mode again.

Scheduled tasks can also arrive through an update. Claude Desktop 5.1231.0 brought over the work of users who had projects, scheduled tasks, or instructions but no sessions, on devices that had migrated earlier and have automatic import on. If such a user had made a project or scheduled task again, it appears twice, and a migrated task that was turned on runs as well as the new one. That migrated task can arrive on **Auto** unless `autoModeEnabled` is `false` when the device updates.